After months of using Claude to plan lessons, a high school chemistry teacher named Ibrahim has connected several apps and added a few plugins to his account. He's curious about trying a more hands-off assistant but dreads explaining his classes and setup all over again.

Claude Duet, Anthropic's standalone proactive agent for work, doesn't start from a blank slate. It uses the memory, skills, plugins, and connected apps already in a user's Claude account. Because it draws on those existing pieces, it has context on the user's work from the very first message. Ibrahim could open the app or claude.ai/duet, pick one task on his plate, and ask Claude to take it on. He also keeps control of what it holds onto: Claude Duet lets users delete their history or reset what it remembers.